**Q: Last I checked, a Code session in a folder shared by two projects in Claude Desktop on 3P got no project tags at all. Still true?**

Only in versions before 20.12914.0, or when both projects have the very same folder. In Claude Desktop 20.12914.0 or later, a Code session running in a folder that belongs to two projects gets the usage tags of the project whose folder is nearest. If both projects have the same folder, the session gets neither project's tags. Earlier versions give the session neither project's tags whenever its folder belongs to two projects. Sessions over SSH or in WSL are a separate case and get only their own tags. Usage tags, the labels for seeing what work costs, are in beta.